Token budget text, which some harnesses show the model along with the amount remaining, influences spending: the size of the displayed budget changes how much Claude Fable 5.2 spends. Anthropic removed a large budget in coding tests at `high` and `xhigh` effort, and cost fell while performance stayed equivalent. If your harness does this, test your tasks with the budget removed. The result applies only to text in the prompt. Task budgets, a beta feature of the Claude API, were not covered by that testing.